# The options behind an unattended repository reviewer

The Claude Cookbook's scheduled repository reviewer is an agent, built on the Claude Agent SDK for Python, that reviews a repository with nobody watching. A function named `review_options` assembles its `ClaudeAgentOptions`. This excerpt leaves out the permission grants, the caps and `resume`:

```python
READ_ONLY_TOOLS = ["Read", "Glob", "Grep"]
MODEL = "claude-sonnet-5"

options = ClaudeAgentOptions(
    cwd=str(repo),
    system_prompt=REVIEWER_SYSTEM_PROMPT,
    tools=READ_ONLY_TOOLS,
    permission_mode="dontAsk",
    model=MODEL,
    strict_mcp_config=True,
    hooks={
        "PreToolUse": [
            HookMatcher(matcher="Read|Grep|Glob", hooks=[deny_reads_outside_repo(repo)])
        ]
    },
    setting_sources=[],
    output_format={"type": "json_schema", "schema": schema},
)
```

**Workspace and tools.** `cwd` places the agent inside the repository under review. `tools` decides which built-in tools exist, and all three of these only read. The system prompt constant tells the agent that it is a scheduled reviewer and should answer with the JSON object that the schema describes. Under `dontAsk` the agent never prompts, and anything not pre-approved is denied.

**Confinement.** A `PreToolUse` hook is a callback that sees a tool call and can deny it. The matcher separates tool names with pipes, so one `HookMatcher` sends Read, Grep and Glob calls alike to the callback from `deny_reads_outside_repo`, which denies paths that resolve outside the repository.

**Isolation.** With `strict_mcp_config=True`, MCP servers configured on the machine or the account stay out of the session. The empty `setting_sources` list keeps filesystem settings out, so a review on a laptop behaves like a review on the box that runs the cron job.

**Reply shape.** `output_format` takes a dictionary with the type `json_schema` and the schema itself, and the reply arrives validated against that schema.